A special education co-teacher has noticed that word lists and sentence starters often appear only on the easiest version of a handout, even though his advanced students also stumble on math language. He wants every group to get the same supports.

The math reference of Anthropic's `k12-lesson-differentiation` skill requires this. All three tiered worksheets (below, at and above grade level) must include four things: a vocabulary glossary, sentence frames, the "If you finish early" anchor task and an open-ended reflective prompt. The requirement exists to meet rubric item O5, which calls for UDL supports across all tiers, not only the Below tier. The skill's default UDL features are sentence stems and a vocabulary glossary.

These four elements are pulled from the `shared` data that all worksheets draw on, so they come out identical across the tiers by construction.